A tester logging bugs on a voice assistant demo hears a faint pop during a reply, checks the terminal, and finds no error message. She has to decide whether something is broken.

The ElevenLabs <> Claude cookbook in the claude-cookbooks repository accounts for the quiet console. Its script, `stream_voice_assistant_websocket.py`, streams MP3 audio in chunks, and some chunks occasionally fail to decode. The script skips them automatically with a try-except pattern in its audio decoding logic. That keeps errors from appearing in the console but may leave brief audio gaps, which are heard as pops or clicks.

According to the cookbook, audio playback continues normally, the pops or clicks are usually imperceptible or minor, the WebSocket connection remains stable, and no functionality is lost. She can record it as expected behavior for MP3 on the ElevenLabs free tier.